**Choosing a skill in the Resend plugin: inbound mail, API work or templates**

The Resend plugin in the Claude plugin marketplace contains five skills: `resend`, `resend-cli`, `react-email`, `agent-email-inbox` and `email-best-practices`. Three questions, based on the plugin's own skill descriptions, help sort a task among three of them.

**Does the content of an incoming email trigger an action?** If so, the task belongs to `agent-email-inbox`. That skill is for any system in which email content sets something in motion. The named cases are AI agent inboxes, automated support handlers and email-to-task pipelines, along with any workflow that processes untrusted inbound email.

**Is the work done against the Resend email API?** The `resend` skill covers this. It applies to sending transactional emails, either singly or in a batch, and to receiving inbound emails via webhooks. Managing email templates, tracking delivery events and managing domains also fall under it.

**Is the task about building the email itself?** Choose `react-email` when building HTML email templates with React components or rendering emails to HTML. It is also the skill for adding a visual email editor to an application using the React Email visual editor.

Inbound mail appears under two skills, and the descriptions draw the line differently. The `resend` skill is listed for receiving messages via webhooks, while `agent-email-inbox` is listed for systems that act on what the messages say. An email-to-task pipeline built on the Resend API matches both descriptions.